Elastic has an integration with the Claude Compliance API, Anthropic's interface for monitoring Claude activity within existing security tools. The integration collects Claude audit and usage activity in order to detect security risks, support compliance requirements, and investigate AI-related incidents. Claude Enterprise plans and Claude Platform customers have access to the Compliance API, and Elastic provides a setup guide.